One request is enough to open a Claude Managed Agents session and put the agent to work right away, with no separate call to send the first message. The response carries a session ID prefixed `sesn_`. In the Python SDK's beta namespace, with an agent ID and an environment ID in the shell, it looks like this:

```python
import os

from anthropic import Anthropic

client = Anthropic()
session = client.beta.sessions.create(
    agent=os.environ["AGENT_ID"],
    environment_id=os.environ["ENVIRONMENT_ID"],
    initial_events=[
        {"type": "user.message", "content": [{"type": "text", "text": "List the files."}]},
    ],
)
```

The opening `user.message` event travels in the `initial_events` list.